Lucía maintains a Go chatbot backend and wants to move one call over to the beta surface. She changed the method name, kept her old parameters, and now the build fails with a type mismatch.

Anthropic's Go SDK places beta methods under `client.Beta`, for example `client.Beta.Models`, `client.Beta.Messages`, `client.Beta.Messages.Batches` and `client.Beta.Agents`. These methods use their own `Beta`-prefixed parameter and response types. `client.Beta.Messages.New` calls POST /v1/messages, the same path as `client.Messages.New`, but the types differ.

```go
// params: anthropic.MessageNewParams, msg: *anthropic.Message
msg, err := client.Messages.New(ctx, params)

// betaParams: anthropic.BetaMessageNewParams, betaMsg: *anthropic.BetaMessage
betaMsg, err := client.Beta.Messages.New(ctx, betaParams)
```

To fix the build, Lucía constructs an `anthropic.BetaMessageNewParams` and updates the code that handles the reply to accept `*anthropic.BetaMessage`.